A retryable error does not end a Claude Managed Agents session the way an unrecoverable one does. After such an error the session is (re)scheduled and stands ready for the orchestration system to pick it up. The status value that reports this situation is `rescheduling`, which leads to `running` in the lifecycle `rescheduling -> running <-> idle -> terminated`.